The break-investigation agent that Morgan Stanley developed with Anthropic on Claude Sonnet 4.6 was in production as of December 18, 2026. It builds on the expertise of controllers, the finance staff who trace mismatched records at the monthly close, and helps them investigate breaks (differences between records). The agent suggests actions for the controllers' review, which Anthropic said lets them spend more time on analysis, judgment, and strategic decisions.